What Claude Code stores after a Claude Console login depends on the route picked at the `/login` prompt, a choice available from v2.1.242. To end up with an OAuth token saved as an Anthropic profile and no API key, pick **Sign in with your Console account**, marked `(recommended)`. To have a Console API key generated and kept alongside your other credentials, pick **Create an API key**, marked `(legacy)`. The browser sign-in happens either way. In organizations that have turned off sign-ins without an API key, developers must take the **Create an API key** route.